Hiro exports an API key in his shell, launches a local MCP server for testing, and finds that the server cannot see the variable. He concludes that the server must be walled off from the rest of his machine.

The first observation is correct for MCP Inspector v2, but the conclusion is wrong. The Inspector does not pass its own environment to a stdio server. On macOS and Linux the server gets a short allowlist (`HOME`, `LOGNAME`, `PATH`, `SHELL`, `TERM`, `USER`) plus its configured `env:` values, which is where Hiro's key belongs. This also means `MCP_INSPECTOR_SECRET_KEY`, the key that encrypts the secrets file, is not handed over directly.

The allowlist is hygiene, not isolation. The server runs with Hiro's user privileges, so it can open `secrets.json`, read `oauth.json` and his catalog, and usually read the Inspector's environment through `/proc/<pid>/environ`.